A security or data-handling link is among the items that the Claude Code communications kit says to have ready before a launch announcement is sent. The link can point to the Data Usage page or to the company's own internal equivalent. The kit gives a simple reason for preparing it ahead of time: "Where does my code go?" will be the first reply to the announcement.